**Fields on Linear's `Issue` type**

*Q: I've been treating a Linear issue's `description` as Markdown. Is that safe? And I can't work out what `descriptionState` and `branchName` hold.*

Yes, `description` on the Linear GraphQL API's `Issue` type is Markdown. `descriptionState` is in ProseMirror format, and `branchName` holds the suggested git branch for the issue. The API reference in the linear-api skill, part of the Linear plugin in anthropics/claude-tag-plugins, annotates two more fields that often come up alongside these. `priority` ranges from 0 to 4, and `relations` covers the links between issues: blocks, blockedBy, related and duplicate.